`"async_tools_unsupported"`, found in `error.details.error_code` of a 400 response, is how Claude Managed Agents rejects a session create that asked for async tools (the option that lets an agent work while tool calls run). It has three possible meanings: a model doesn't support async tools, they aren't offered to the caller, or they aren't offered for the session's configuration. To recover, create the session again and leave the `async_tools` field out of the request.